**`invalid_request_error` and the thinking prefix failure**

`invalid_request_error` is the type on every 400 error from the Claude API, so it says nothing about which 400 occurred. One such error, raised on models with preserved thinking like `claude-haiku-5-5`, reports a thinking block whose preceding content changed after Claude wrote it. That error also lacks `error.details.error_code`. Its `message` field is the only handle, which makes it an exception to the advice against matching error text. Match one phrase, as this Python helper does, because the other wording can change, including the sentence naming what changed.

```python
def is_prefix_failure(message: str) -> bool:
    return "The block is bound to a different conversation" in message
```